# Briefing for AWS teams: three platforms, three fallback credit lists

"Claude on AWS" can mean three different platforms, and the fallback credit beta treats them separately. Fallback credit (header `fallback-credit-2026-07-01`) works on the Messages API: a refusal returns a token, and a retry on another model that sends it as `fallback_credit_token` pays the read price for what the first model read from its cache.

**Claude Platform on AWS** has the longest of the three lists. It includes three Opus versions (Claude Opus 5.6, 5.5, 5), two Sonnet versions (Claude Sonnet 5.6, 5.5) and three Fable versions (Claude Fable 5.2, 5.1, 5). Claude Mythos isn't on it.

**Amazon Bedrock** covers Claude Fable 5.1, Claude Fable 5, Claude Mythos 5.1, Claude Opus 5.5, Claude Opus 5 and Claude Sonnet 5.5. It is the one AWS platform with a Mythos model. Claude Mythos 5.2 is listed on none of the three.

**Amazon Bedrock (bedrock-runtime)** covers Claude Fable 5.2, Claude Opus 5.6 and Claude Sonnet 5.6. These three don't appear on the Amazon Bedrock list, and the six Amazon Bedrock models don't appear here.

## Identity on Bedrock

Both Bedrock offerings lack workspaces, so a token there is bound to your caller identity. Claude Models on Google Cloud (Google managed) follows the same rule for the same reason. A system that spreads its calls over several identities should keep each refusal and its retry under one.

## Error handling

Plan for rejected tokens on whichever platform you pick. A token sent as a bare string uses the default behavior, where failure returns a 400 error that your retry code has to handle.